**Reading the async tools model lists as subtractions from 14**

Memorizing a separate model list for each cloud is hard, so it helps to learn one list and then what a platform leaves out of it. The feature in question is async tools on the Messages API, which let an application report a slow custom tool call as still running and send its outcome in a later message.

The starting point is the fullest list, with 14 models:

| Family | Versions |
| --- | --- |
| Claude Fable | 5.2, 5.1, 5 |
| Claude Mythos | 5.2, 5.1, 5 |
| Claude Opus | 5.6, 5.5, 5, 4.8 |
| Claude Sonnet | 5.6, 5.5, 5 |
| Claude Haiku | 5.5 |

Four platforms offer all of it: the Claude API, Claude Models on Google Cloud (Anthropic managed), Claude Models on Google Cloud (Google managed), and Microsoft Foundry (hosted on Anthropic).

*Take away the Claude Mythos row.* The 11 models that remain are the async tools list for Claude Platform on AWS: Claude Fable 5.2, 5.1 and 5; Claude Opus 5.6, 5.5, 5 and 4.8; Claude Sonnet 5.6, 5.5 and 5; and Claude Haiku 5.5.

*Then take away the Claude Fable row and Claude Opus 5.6.* Seven models are left, and they are the list for Microsoft Foundry (hosted on Azure): Claude Opus 5.5, 5 and 4.8; Claude Sonnet 5.6, 5.5 and 5; and Claude Haiku 5.5. On Microsoft Foundry, then, hosting decides between 14 models and half that number.

Two gaps show up along the way. Claude Mythos is missing entirely from both Claude Platform on AWS and Microsoft Foundry (hosted on Azure). Claude Fable is missing entirely from just one platform that offers async tools, and that platform is Microsoft Foundry (hosted on Azure).